Domain for Anything by WeInc, a Claude marketplace plugin for pointing one's own domain at a page, requires a WeInc account. A user without one can create it free when Claude asks them to sign in. Forwarding a domain to any link costs nothing, while putting a WeInc website on one's own domain is part of WeInc's Starter offering.